A compliance analyst at a telecom provider is about to forward a rule-versus-policy comparison to his boss and asks whether the section numbers and dates in it can be trusted as written.

They need checking first. The output template of the `policy-diff` skill, in the regulatory-legal plugin of Anthropic's claude-for-legal repository, ends with a warning headed "Verify citations before relying on them." It says the regulatory citations and policy references were AI-generated and have not been checked against a primary source, and that such citations "are sometimes fabricated, misquoted, or stale."

Before acting on a requirement, the reader should confirm the rule against Westlaw, the firm's research platform or the issuing authority's website, checking accuracy, effective date and current status. Source tags such as `[Federal Register]` or `[web search — verify]` show each citation's origin; `verify` tags carry higher fabrication risk and should be checked first.